**Q: Our trial does no genetic testing, so I assume I can skip the topic in the stored-specimens part of the FDA/NIH template that comes with the clinical-trial-protocol skill. Correct?**

No. Section 10.1.4, "Future Use of Stored Specimens and Data", of `FDA-Clinical-Protocol-Template.md` in the anthropics/healthcare repository says: "Include a statement that genetic testing will or will not be performed." A trial without genetic testing therefore says so explicitly rather than staying silent. For further information on the future use of study records, Section 10.1.4 refers the writer to two other places in the template: Section 10.1.3, Confidentiality and Privacy, and Section 10.1.9, Data Handling and Record Keeping.